A logistics company's developer is building a wallboard that should read "X of Y security controls passed" for each Claude Enterprise organization. She calls the Compliance API's Security posture results endpoint, `GET /v1/compliance/organizations/{organization_id}/security_posture`, and finds a list of controls with no score and no counts, overall or per group. The client computes both numbers itself. To count as the summary line on the Security posture page does, take entries rated `passed` as the first number. The total covers entries rated `passed`, `failed`, or `not_attested`, minus any whose `status` is `attestation_not_enabled`, meaning nobody can attest to that control. Entries rated `descriptive` belong in neither number. In Python, with `posture` holding the parsed response:

```python
controls = posture["controls"]
passed = sum(c["rating"] == "passed" for c in controls)
total = sum(
    c["rating"] in ("passed", "failed", "not_attested")
    and c["status"] != "attestation_not_enabled"
    for c in controls
)
```